A script is ready to run at a call-center software company. It would register customers with Anthropic in bulk for three Claude-based products: an agent-assist sidebar, a call summarizer and a supervisor chat. The company is about to offer clients zero data retention on certain Claude models, and the engineer has guessed how many records to create.

The script should wait for one earlier step. These records are Claude Platform user profiles, which let Anthropic separate one end customer's requests from others'. A platform that offers end customers zero data retention on certain models, or offers them Enterprise Frontier Safeguards, first classifies each offering. That classification sets how many user profiles are needed.

So the engineer classifies the sidebar, the summarizer and the chat, takes the count from the results, and only then calls `POST /v1/user_profiles`. Doubts about any one product go to the Anthropic account team.